Claude Platform on AWS and Amazon Bedrock both offer Claude through AWS, and they differ in who operates the stack. For Claude Platform on AWS, Anthropic runs inference, acts as the inference data processor, and manages rate limits and quotas. For Amazon Bedrock, AWS holds all three roles, and this is true of both its `bedrock-mantle` and `bedrock-runtime` endpoints.